Omar manages a neighborhood food bank and codes a little on weekends. He has a loose idea for a volunteer sign-up page but cannot yet say who should see what or how shifts get cancelled. He wants to sort that out before any code exists.

With the Superpowers plugin installed in Claude Code, skills are invoked with slash commands. The one for Omar's situation is:

```
/brainstorming
```

This command explores requirements and design before implementation. Superpowers runs it as a Socratic brainstorming session, a question-driven exchange whose purpose is to refine the requirements before coding begins. Omar would type the command, describe his sign-up page, and work through the open points about shifts and visibility while the project is still only a description.